**I'm logged in to Claude Code and even have `CLAUDE_CODE_OAUTH_TOKEN` set. Why won't `--bare` use my credentials?**

Bare mode doesn't look at any of those. It passes over the claude.ai login, the Console login, and the `CLAUDE_CODE_OAUTH_TOKEN` variable.

To reach the Anthropic API from a `--bare` run, you have two choices:

1. Create a key in the Claude Console (platform.claude.com) and put it in the `ANTHROPIC_API_KEY` environment variable.
2. Include an `apiKeyHelper` in the JSON you pass with `--settings`.

The situation differs if you run Claude Code through a cloud provider. Amazon Bedrock, Google Cloud's Agent Platform, and Microsoft Foundry keep reading their own provider credentials in bare mode, the same as they usually do.